Two different events on an MCP server end the same way for a Claude Managed Agents (beta) agent whose self-hosted sandbox worker wraps that server as custom tools. One is a response holding content that cannot be expressed as a tool result, an audio block or a resource link for example. The other is an outright tool error reported by the server, say from a failed lookup. The first surfaces as an error, and for the second the worker posts an error tool result that the model can respond to.